**Q: My understanding is that Claude Desktop telemetry starts out disabled only on FedRAMP hosts, and other bootstrap-server deployments don't get that default. Still accurate?**

That described the earlier behavior. Claude Desktop v1.24012.0 (2026-07-21) changed telemetry on third-party (3P) bootstrap-server deployments, which receive configuration from a bootstrap server, to default to disabled until the server explicitly enables it. Before that release, the default applied only to FedRAMP hosts. If you want telemetry on in such a deployment, the bootstrap server has to enable it.

The release also added the ability to disable error and usage reporting through bootstrap configuration.